Platform lead Nkechi is writing an internal guide and needs one clear answer for it: when an engineer hands a coding task to Claude from a browser, on whose machine do the commands run, and who keeps that machine walled off?

For a Claude Code cloud session, the default is an isolated VM that Anthropic manages. The session's shell commands and file edits happen there. The answer changes for sessions that her organization routes to a self-hosted environment. Those run on the company's own infrastructure, and the responsibility moves with them: her deployment has to handle isolation and network egress, meaning traffic leaving the environment. Nkechi's guide therefore lists two cases, one for Anthropic-hosted sessions and one for self-hosted sessions, with her team named as owner of isolation and egress in the second.